AWS Startup Advisor, listed as a plugin in the Claude marketplace on claude.com, covers work on existing applications as well as the design of architectures. Its listing names two such tasks. The plugin can move a user's model calls to Amazon Bedrock, and it can investigate production incidents. Both are capabilities that the listing claims for the plugin, which operates within the user's coding assistant.